**Separating new TRES contacts from updates**

An address in an import file is either new to the TRES address book or an update that will receive a new name or tags. Telling the two apart requires the current entries, retrieved in pages of 500:

```graphql
customAccountNameLabel(limit: $limit, offset: $offset) {
  results {
    originalIdentifier
    labelValue
    tags
  }
  totalCount
}
```

Entries are indexed by `originalIdentifier.lower()` and compared with the file. The user sees the breakdown, along with a few old name → new name examples when updates exist, before the import continues. This comparison runs only at 50 rows or more, in the tres-import-contacts skill of the TRES Finance plugin for Claude Code.